**Can the server tell my Go client whether and when to retry?**

*Beginner question. Is retry behavior in the Anthropic Go SDK purely client-side logic, or does the Claude API get a say?*

The API gets a say through two response headers. The first is `x-should-retry`, which holds `true` or `false`. For most methods, such as `client.Messages.New()`, the SDK obeys this header when it's present and sets the HTTP status aside. The second is `retry-after`, which states how long to wait before the next attempt. Without it, the SDK falls back to a short exponential backoff, meaning a delay that grows from one attempt to the next.

Some create methods, such as `client.Beta.Agents.New()`, are an exception. They retry only on a 429 response or a failure to connect, even when a response carries `x-should-retry: true`.